**Readiness checklist: an ECS task that will call the Claude API with STS tokens**

Run through these checks before configuring Workload Identity Federation (WIF) for an ECS task. In this setup the task gets an AWS-signed token from STS `GetWebIdentityToken` and exchanges it to authenticate to the Claude API. The same list applies to a Lambda function or an EC2 instance.

- [ ] **The task has an IAM role attached.** Every AWS workload type used with WIF needs one, EKS pods included.
- [ ] **The workload contains AWS tooling.** Either the `aws` CLI or an AWS SDK has to be available inside it.
- [ ] **The account setting is on.** In the AWS console, open **IAM**, then **Account settings**, and confirm that **Outbound web identity federation** is enabled. It is off by default and applies to the account as a whole. With it off, expect `OutboundWebIdentityFederationDisabledException` from `GetWebIdentityToken`.
- [ ] **The role may request tokens.** Attach this policy to the role that the task runs as:

```json
{
  "Version": "2012-10-17",
  "Statement": [
    {
      "Effect": "Allow",
      "Action": ["sts:GetWebIdentityToken"],
      "Resource": "*"
    }
  ]
}
```

- [ ] **The issuer URL is written down.** Once outbound federation is enabled, the same settings page shows **Get Token Issuer URL**, with a value like `https://<uuid>.tokens.sts.global.api.aws` that belongs to this AWS account alone. In Python, `boto3.client('iam').get_outbound_web_identity_federation_info()` retrieves it.
- [ ] **Claude Console access is arranged.** Whoever finishes the setup needs permission to create service accounts, federation issuers, and federation rules for the Anthropic organization.